Markdown is the format that a script or agent receives when it requests a Claude Platform docs URL ending in `.md`. This command retrieves the release notes in that form:

```bash
curl https://platform.claude.com/docs/en/release-notes/overview.md
```

The first part of the address, `https://platform.claude.com/docs/en/`, is shared by the English pages. It points to platform.claude.com, where the up-to-date documentation for Claude Platform is published.